Passing Claude safeguards on to your own customers starts with one of two questions. If you plan to give those end customers zero data retention (ZDR), the first question is which of them are eligible. If you plan to give them Enterprise Frontier Safeguards (EFS), ask whether each offering is promptable, because the answer decides most of the rules you must follow. Those EFS rules are the requirements for promptable and non-promptable offerings.